**A lone failed revision 1**

One failed revision, numbered 1, and nothing else in the output of `helm history mcp-tunnel -n mcp-tunnel` means that the first install of a Claude Enterprise MCP tunnel failed. Removing the release and installing the chart again is reserved for that situation. A failed upgrade is different: the release remains in place and the same `helm upgrade` runs a second time. The removal command, which leaves the `mcp-tunnel` Secret behind, is:

```bash
helm uninstall mcp-tunnel -n mcp-tunnel
```

Substitute a custom install name for `mcp-tunnel`. Release 3.0.0 is the floor for research preview tunnels.